"If one of our clients does something shady, do all the others get cut off too?" a CTO asks during a design review. His platform currently sends every model request looking the same, with nothing that tells one client from another. It is a Constrained Offering approved through Anthropic's Cyber Verification Program.

As built, that outcome is possible. The Anthropic Cyber Defender Program Requirements (version 1.0, effective November 16, 2026) require the company to attach a unique identifier for the relevant Approved End Customer to each Program Model request. If identifiers are not configured by Approved End Customer, Anthropic may need to suspend Program Model access for the entire Program Offering, instead of for one individual customer, to address suspected misuse. His team should give each Approved End Customer its own identifier and include it on every request to a Program Model.